**Q: I spotted `broker.place_order` among the launch-your-agent skill's schemas. So my first version can place real trades?**

No. Anthropic's launch-your-agent skill for Claude Managed Agents marks this template as mock or paper only, and says real execution is always a gated later version. The schema describes the shape of a would-be order:

```jsonc
// broker.place_order  (mock / paper only — real execution is always a gated later version)
{"type":"object","required":["ticker","side","quantity","order_type"],"properties":{
  "ticker":{"type":"string"},
  "side":{"type":"string","enum":["buy","sell"]},
  "quantity":{"type":"number"},
  "order_type":{"type":"string","enum":["market","limit"]},
  "limit_price":{"type":"number"},
  "time_in_force":{"type":"string","enum":["day","gtc"],"default":"day"}}}
```

Four fields are required: `ticker`, `side` (buy or sell), `quantity` and `order_type` (market or limit). The optional ones are `limit_price` and `time_in_force`, which accepts day or gtc and defaults to day.